Sofia writes shared tooling for her company's developers. She built a Claude Code skill that updates API client code, and colleagues complain that `/rewind` doesn't undo what it does. Her current advice is to commit before every run.

Her skill uses `context: fork`, and a forked skill runs in the background by default. Rewinding then restores only files Claude had already edited in the conversation. A fork that runs in the foreground behaves differently: it edits the working tree during the user's own turn, so rewinding restores its edits as usual.

Sofia gets that behavior by setting both values on the skill:

```yaml
context: fork
background: false
```

A few situations run a fork in the foreground regardless of this setting. With the change, colleagues can run `/rewind` and choose **Restore code**.